`k12-lesson-differentiation` is an agent skill in Anthropic's `anthropics/k12-teacher-skills` repository that adapts a lesson into tiered versions. Among its instructions for below-tier documents, the student pages for the group below proficiency level, is a ban on certain phrasings around supports. Claude is told not to write "Use this if you need it" or "Here is a sentence starter". The skill's objection to both is that such wording "names the support as a crutch."